Seating charts are the hardest job in a wedding-planning tool. Its chats run on Claude Sonnet 5.6, and the developer wants to send the seating step to a second model without losing what has been worked out about feuding relatives.

Choose Claude Opus 5.6 for that step. It is the only other model that reasoning from Claude Sonnet 5.6 carries over to. With any other target, such as Claude Sonnet 5.5, the API drops the Claude Sonnet 5.6 thinking blocks, which hold that reasoning, because the target can't read them. Dropped blocks aren't billed.

A detour doesn't lose that reasoning for good. If the chat later returns to Claude Sonnet 5.6, the model reads its own thinking blocks again. Keep sending the full history on every turn, whichever model is answering, so those blocks remain in the conversation.